# Decision guide: Archive, Delete or Remove for organization resources in the Anthropic Go SDK

The Anthropic Go SDK (anthropic-sdk-go) uses a different method name for ending a resource under `client.Organization`, depending on the resource. Each method below takes a `context.Context` and one ID string.

| Resource | Method | Request | Result |
|---|---|---|---|
| Federation rule | `Federation.Rules.Archive` | POST /v1/organizations/federation_rules/{federation_rule_id}/archive | `*anthropic.FederationRule` |
| Service account | `ServiceAccounts.Archive` | POST /v1/organizations/service_accounts/{service_account_id}/archive | `*anthropic.ServiceAccount` |
| Invite | `Invites.Delete` | DELETE /v1/organizations/invites/{invite_id} | `*anthropic.OrganizationInviteDeleteResponse` |
| User | `Users.Remove` | DELETE /v1/organizations/users/{user_id} | `*anthropic.OrganizationUserRemoveResponse` |

**Choose `Archive`** for a federation rule or a service account. The request is a POST to an /archive path, and the result has the resource's own type.

**Choose `Delete`** for an invite and **`Remove`** for a user. Both send DELETE to the resource's path and return a dedicated response type.

## Finding the resource first

Each of the four services has a `List` method, and the pagination type splits along the same line as the table.

The two resources that are archived come back in a `pagination.PageCursor`. `client.Organization.Federation.Rules.List` takes `anthropic.OrganizationFederationRuleListParams`, calls GET /v1/organizations/federation_rules and returns `*pagination.PageCursor[anthropic.FederationRule]`. `client.Organization.ServiceAccounts.List` takes `anthropic.OrganizationServiceAccountListParams`, calls GET /v1/organizations/service_accounts and returns `*pagination.PageCursor[anthropic.ServiceAccount]`. The workspace lists nested under rules and service accounts also use `pagination.PageCursor`.

Invites and users come back in a `pagination.Page`. `client.Organization.Invites.List` takes `anthropic.OrganizationInviteListParams`, calls GET /v1/organizations/invites and returns `*pagination.Page[anthropic.OrganizationInvite]`. `client.Organization.Users.List` takes `anthropic.OrganizationUserListParams`, calls GET /v1/organizations/users and returns `*pagination.Page[anthropic.OrganizationUser]`.